Two clicks from the homepage is as far away as a site's "money pages" should be. Across all pages, the name, address and phone number should stay the same. Within a single page, there should be exactly one H1 heading that fits the topic, H2s and H3s nested by sense and not picked for appearance, and alt text that describes each image instead of listing keywords. These requirements are on-page checks in the audit checklist used by the seo-ai-visibility skill of Anthropic's Small Business plugin.